`filter[]` scopes the results of the Claude API's Get Chat Project Usage endpoint, which Claude Enterprise organizations call with a `read:analytics` key. Each entry has the form `dimension:value`, and the supported dimensions are `project_id`, `rbac_group_id` and `user_id`. An unsupported dimension returns 400. Repeating the parameter gives OR within a dimension and AND across dimensions, and a request holds at most 100 entries.

```
GET /v1/organizations/analytics/apps/chat/projects?filter[]=rbac_group_id:{id}
```